A contract memo whose reviewer note and finding blocks are all marked `[PROVISIONAL]` was produced without the team's playbook. It assumes US jurisdiction, a lawyer as the user and a middle appetite for risk, and it closes by calling itself a generic run and pointing the user to `/commercial-legal:cold-start-interview` for calibrated output. Those markings and defaults are what the vendor-agreement-review skill, in Anthropic's commercial-legal plugin, prescribes for its provisional mode.